Before running the Anthropic Terraform provider against Amazon Bedrock, make sure `ANTHROPIC_BEDROCK_BASE_URL` is not set, since its presence stops the provider. Three other variables, `ANTHROPIC_API_KEY`, `ANTHROPIC_AUTH_TOKEN`, and `ANTHROPIC_BASE_URL`, are simply ignored. The provider block can't use `organization_id`, `profile`, `api_key`, `auth_token`, or `base_url` either. All of these limits come with the setting `platform = "bedrock"`.